# How to audit the API key exception in a Claude Console organization

The Claude Admin API reserves sensitive actions, such as changing a member's role or enabling an API key, for access tokens unless an admin has made an exception for API keys. These steps establish whether that exception is active and whether it should stay.

1. **Look at the current state.** Open the Security page of the Claude Console at https://platform.claude.com/settings/security and find **Allow API keys to perform sensitive actions**. Turning on this setting is how an admin makes the exception.

2. **Check it even if no admin remembers enabling it.** Anthropic switched the setting on for some organizations so that their existing scripts would keep working. The only way to know your organization's state is to look.

3. **List what still relies on it.** The exception exists for tools that can't send an access token and for automated jobs that have to manage admins. A script outside both categories can send an access token with the `org:admin` scope instead.

4. **Disable it when the list is empty.** The setting should be off as soon as no tool or job needs it.

5. **Know where changes are recorded.** In the Compliance API's Activity Feed, a change to this setting appears in `claude_organization_settings_updated` as an update named `api_key_sensitive_actions_enabled`. Those two identifiers are what to look for when reviewing the setting's history.